**Why a Claude-made widget shows older data**

Stale content on a home screen widget built by Claude may come from Battery Saver, which limits refreshes to the moments when someone presses one of the widget's buttons or opens Claude. An idle phone also slows the loading of new data. Otherwise the usual interval is 15 to 60 minutes, and a dark screen doesn't halt it. This schedule describes custom widgets in Claude for Android (beta; Pro, Max, and Ultra plans).